**Where a follow-up ends scripts even after a refusal**

After a refusal, a message to the primary thread leaves scripts open, yet another kind of thread loses them. There, every stop but the budget means that the next message ends scripts if it arrives before the thread is idle. Scripts waiting only for your answer survive, and errors that come as a thread starts to run again are exempt. The server also ends, after such stops, any scripts it paused while the agent had a lot of unread output. In Claude Managed Agents (beta) with async tools, that thread is a subagent's thread.